Rafael administers developer tools at a publishing company. He has been keeping a spreadsheet, asking each engineer by chat whether they have signed in yet and which Claude Code version they run.

His organization manages Claude Code from the Enterprise Admin Console, where usage analytics covers this. Claude Code downloads the console settings when a developer signs in, at each start, and every hour while a session is open. When usage analytics is on, Anthropic records these downloads. Each record includes the developer's Claude account ID, the time, and the Claude Code version. The organization's administrators can see the records next to the developer's name and email.

If usage analytics is on, Rafael's sign-in message to developers should also tell them what administrators can see from these downloads.